**I've long had a `PreToolUse` hook on Windows that doubles backslashes so Bash commands work. Claude Code now refuses most of those commands. How do I make the hook work again?**

Don't repair it; remove it. On Windows, Claude Code 2.1.341 (December 9, 2026) changed Bash to refuse most commands whose backslashes a `PreToolUse` hook doubled. There are two reasons to delete such a hook. It hasn't been needed since version 2.1.340, and keeping it is dangerous, because it can make `rm` delete the wrong files. The refusal covers most affected commands rather than all of them, so it isn't a complete safeguard while the hook stays in place.